After a late-night deployment, an on-call engineer at a retailer needs proof that the Claude apps gateway is really leaving name lookups to the company proxy. He had been planning to inspect proxy traffic by hand.

The gateway's boot log answers it directly. When proxy-only egress (v2.1.277 or later, requested with `CLAUDE_GATEWAY_PROXY_IS_EGRESS_BOUNDARY=1`) is active, this line appears at the default log level:

```text
network: proxy <host> is the egress boundary
```

The mode, which sends hostnames to the proxy unresolved, has three conditions: `HTTPS_PROXY` or `HTTP_PROXY` is set, `NO_PROXY` and `no_proxy` are empty, and `CLAUDE_GATEWAY_ALLOW_LOOPBACK` isn't turned on. If one isn't met, the log shows a warning that names the variable, and the gateway keeps its default behavior. The engineer looks for either the confirmation line or that warning.